Claude Sonnet 4.5 has a different lifecycle status depending on the platform. On Anthropic-operated platforms such as the Claude API, it was retired on November 30, 2026. On Amazon Bedrock (`bedrock-runtime`), it is available as a deprecated model, meaning still functional but no longer recommended. Amazon Bedrock is partner-operated and sets its own retirement schedule.